Choosing the longer cache duration on Claude Opus 4.8 adds $3.75 per million tokens written: the 1-hour write is $10 / MTok (per million tokens), compared with $6.25 / MTok for the 5-minute write. Reading from the cache is billed at $0.50 / MTok on this model, a tenth of its base input price. These three figures make up the prompt caching rates for Claude Opus 4.8.